**Q: I've worked in GIS for years and spend most of my time on individual layers. What does the Felt Maps plugin give Claude at that level?**

The Felt Maps plugin on the Claude marketplace lists several tools for map layers in Felt. Four of them start with get, inspect or poll: `get_map_layers`, `get_layer_properties`, `inspect_layer_columns` and `poll_layer_processing_status`. Three more start with update, delete or duplicate: `update_layer_properties`, `delete_layer` and `duplicate_layer_to_map`. These seven come from the Felt MCP server, which the listing says lets Claude build and style map layers with Felt Style Language (FSL). Other tool names in the list mention layers too, including `import_layer_from_url` and `create_layer_from_data_source`.